Kwame owns the Claude organization at a solar installation company and is about to connect Databricks. His plan is to type "Databricks" in the name field every time, which would leave installers and schedulers looking at three entries they can't tell apart.

Each Databricks server is added to Claude as a separate connector, so a unique name for each one helps. He sets the name while adding the custom connector under Organization settings > Connectors, right after entering the integration URL for the Databricks workspace. Suggested names are:

- "Databricks UC" for the Functions Server, which runs Unity Catalog functions
- "Databricks Genie Agent" for the Genie Agent Server, which turns plain English into SQL for one Genie Agent
- "Databricks Search" for the AI Search Server, which searches indexed documents and datasets by meaning

Users later connect each one individually, choosing among these entries.